The primary release manager of a Model Context Protocol (MCP) specification release is accountable, under SEP-3398 (accepted 2026-10-14), for the release calendar, review scheduling, scope tracking, freeze coordination, SDK readiness, publication and communication. The secondary release manager takes part in that work, maintains the review queue and handoff notes together with the primary, and learns the release procedures. Both coordinate and escalate decisions. Authority to accept a SEP (an MCP proposal) or to grant an exception stays with the roles that SEP-3398 specifies.